Code generation for developer queries was the starting point for bringing large language models into online search, by the account in an Anthropic customer story. The year was 2021, and the story credits one company with being the first to integrate LLMs into a search context. That company is You.com, which went on to select Claude as a key AI model for its platform.